**Checklist for a valid spend cap value**

Before sending a spend cap for a Claude Managed Agents (beta) session, check four things. The value is quoted as a string, which keeps float rounding away from it. It is a whole number of US cents, so decimal forms like `"25.00"` are rejected and $25 is written `"2500"`. It has no leading zeros. It is greater than zero. These rules govern the `amount` field inside the budget's `max_list_cost`.